**Data retention terms appear after Save during CMEK setup**

Some administrators attaching a customer-managed encryption key (CMEK) on Claude Platform must click **Accept** on data retention terms once they have clicked **Save**. The same administrators need to select **Standard data retention** right after choosing the workspace, so that the **Encryption key** setting becomes visible. Attaching remains irreversible for them too. These additional steps apply to organizations with legacy zero data retention, abbreviated Legacy ZDR.